While building a recipe-suggestion backend in Go, a developer wanted to be sure the Claude client got its standard settings. She fetched the library's defaults herself, appended her own API key option, and handed the whole list to the constructor. On machines with a key in the environment, all requests now fail.

In the Anthropic Go SDK v2 (API version `2026-10-21`), `anthropic.NewClient` already applies `anthropic.DefaultClientOptions()`. If its result is passed in again, the credential it found in the environment counts as one she passed. Together with her `option.WithAPIKey`, that makes two credentials, which v2 treats as an error. `NewClient` returns no error, so the failure shows up on every request.

She should remove the `anthropic.DefaultClientOptions()` result from the arguments and pass only her own option:

```go
client := anthropic.NewClient(option.WithAPIKey(apiKey))
```